**Which PHP SDK release brought per-user cost reports and plugin administration**

Administrators who want usage and cost broken down per user, or who need to remove a plugin's org-wide installation setting from PHP code, gained both abilities on 2026-09-30. That day's Admin API additions also covered Plugins and Plugin Marketplaces, along with Claude Enterprise analytics, spend limits, and role-based access control (RBAC) groups and roles. The Organization API endpoints reached general availability in the same release. All of this shipped in the Anthropic PHP SDK as version 0.53.0.